The Tres Finance ERP rule engine, as described by the `tres-erp-rule-suggestions` skill in the TRES Finance plugin for Claude Code, lets one transaction match multiple rules, each setting different account fields. The engine accumulates accounts from every matching rule. A transaction might take its `inventory_account` from an asset rule, its `income_account` from a tag rule and its `fee_account` from a wallet rule. Where rules set the same account field, the more specific rule, meaning the one with more conditions, takes precedence over a broader one.